Choosing the right model ranks among the most direct levers on Claude API latency, the delay while a model processes a prompt and generates output. Anthropic offers a range of Claude models that differ in capabilities and in performance characteristics. The developer looks at the specific requirements of the use case and selects the model that fits best on two counts: speed and output quality.